A developer building a chess coaching service names a model when he saves his assistant's configuration, and it runs fine. Now he wants to tune speed or effort, but a plain model name leaves nowhere to put such settings.

In Claude Managed Agents (beta), the `model` parameter of `client.beta.agents.create` accepts two forms. The short one is a bare string, which uses `standard` speed:

```python
model="claude-opus-5-6"
```

The long one is a config object that holds `id` along with `speed`, `effort` and `inference_geo`:

```python
model={"id": "claude-opus-5-6", "effort": "high"}
model={"id": "claude-opus-5-5", "speed": "fast"}
```

These Python snippets are alternatives. He switches to the object form to set any of the three options. The fast example uses Claude Opus 5.5, which supports `speed: "fast"` in Managed Agents on the Claude API and on Claude Models on Google Cloud (Anthropic managed).